# Vendor Risk Review in Claude Cowork

Vendor risk review is an operations task for Claude Cowork that takes roughly 10 minutes. Claude reads a vendor's security and contract documents, scores them against the company's own risk framework, and returns a go/no-go recommendation together with the mitigations that are required.

## The Operations plugin

A ready-made starting point is the Operations plugin, a package of skills for running business operations. Its scope covers vendor management, process documentation, change management, capacity planning and compliance tracking. Each skill has a name that begins with a slash, and the plugin includes `/risk-assessment` along with other operations skills.

The job of `/risk-assessment` is to identify, assess and mitigate operational risks. Every risk that it finds is scored on two dimensions, likelihood and impact, and the output lists mitigations with an owner attached.

Installing the plugin is optional. In organizations where an admin manages plugins, the Operations plugin may not be available yet. The reviewer can skip it in that case, because a vendor review prompt works without the plugin.

## Connectors

Claude is more capable when it works directly with the systems that a team already uses. A connector provides that link, and the reviewer adds one for each tool that Claude should use, such as Google Drive or Microsoft 365. Permissions and access remain under the user's control.